**If I choose the Anthropic-hosted version of Microsoft Foundry over the Azure one, do I gain Managed Agents with adaptive thinking?**

No, the hosting choice doesn't change that. Microsoft Foundry (hosted on Anthropic) and Microsoft Foundry (hosted on Azure) both list adaptive thinking as available through the Messages API, and neither lists Managed Agents for it. Adaptive thinking is how Claude determines, for each request, whether to think and for how long.

What the Anthropic-hosted option does add is model choice: 17 models instead of seven. Managed Agents is listed for adaptive thinking on the Claude API, Claude Platform on AWS, and Claude Models on Google Cloud (Anthropic managed).